Training for his first half marathon, Kwame asks Claude for Android how his resting heart rate has changed recently. No numbers come back, although his running app has months of entries.

Claude for Android reads fitness data through Health Connect, Android's centralized platform for health and fitness data. This feature is in beta and has eligibility requirements, which Kwame should verify whenever health data isn't appearing or seems incomplete:

- His Claude plan must be Pro, Max, or Ultra.
- He must be located in the US.
- His phone must run Android 14 or later.

Health is an exception among Claude's Android app connections, since features such as drafting messages and setting timers work on all Claude plans. Being able to set an alarm through Claude therefore doesn't show that Kwame qualifies for health features.